**Q: I've set up plenty of analytics integrations. Which tools does the Funnel plugin give Claude for working with data and fields?**

Funnel's listing in the Claude marketplace names six tools in that area. Three concern data and dimensions: `prepare_data`, `query_data` and `get_dimension_values`. Another three have fields in their names: `search_fields`, `mutate_fields` and `apply_field_mutation`. Note that field mutation appears as two separately listed tools, `mutate_fields` and `apply_field_mutation`. Funnel also lists `list_guides` and `search_tools`. None of these eight names carries the `measurement_` prefix that 13 of the marketing analytics plugin's 24 tools have. The listing provides the names without parameters or further description.